**Our workload leans heavily on prompt caching. Did Claude Mythos 5.2 change only input and output prices, or cached reads as well?**

All three prices are lower on Claude Mythos 5.2. The rates per million tokens, in USD, are:

| Token type | Claude Mythos 5.1 | Claude Mythos 5.2 |
|---|---|---|
| Input | $10 | $8 |
| Output | $50 | $40 |
| Prompt cache reads | $0.25 | $0.20 |

For example, 100 million cache read tokens cost $25 on Claude Mythos 5.1 and $20 on Claude Mythos 5.2. The cache read price differs by model, so neither figure applies to Claude models in general. Re-baseline cost on your own workload after the switch.